Twelve tools appear on one Claude marketplace listing. Five have names beginning with "Search": SearchWixWDSDocumentation, SearchWixRESTDocumentation, SearchWixSDKDocumentation, SearchBuildAppsDocumentation and SearchWixHeadlessDocumentation. Two begin with "ReadFullDocs": ReadFullDocsArticle and ReadFullDocsMethodSchema. Three mention Wix sites: CallWixSiteAPI, ListWixSites and ManageWixSite. WixREADME and SupportAndFeedback complete the count. Together these make up the tool set of the Wix connector for Claude.